Dana, a data analyst, often presses `Esc` halfway through Claude's work in Claude Code, and scratch files from the abandoned turn pile up. Her cleanup script is attached to the `Stop` hook event, which does not run after an interrupt.

The `Interrupt` hook event covers this case. It runs when an interrupt ends Claude's turn in the main conversation, such as when she presses `Esc`, and it is meant for logging an interrupted turn or cleaning up after one. A hook is a handler, such as a shell command, that Claude Code runs automatically when the event fires, so she can point an `Interrupt` hook at the same script.

The event requires Claude Code v2.1.335 or later. Claude Code ignores the hook's output and exit code, apart from `terminalSequence`, so her script's value lies in what it does rather than what it returns.